**Q: Before I move everything over to Claude, I'd like to hang on to my own copy of what my old assistant remembered. Is there a tidier way than scrolling back through that chat?**

If your current AI service supports generating files, ask it to export your memory as a Markdown file and save that for your records. This is an optional extra to the normal move, in which you run Anthropic's recommended export prompt in the old service and paste the resulting text into Claude's memory import box. Claude's memory imports are experimental and may not always incorporate everything, and Claude may not retain personal details unrelated to work.